**Q: I'm about to run my Claude Agent SDK app as root on a Linux machine with `bypassPermissions`. Anything to watch for?**

Yes: change the user. On Linux and macOS, use the `bypassPermissions` permission mode as a non-root user to avoid a startup failure. If you already see the app fail at startup in this mode, check whether it's running as root.

Consider also whether you want this mode at all. It auto-approves tool uses without prompting, apart from the actions no mode auto-approves, and it gives Claude full system access. It belongs only in controlled environments where you trust all possible operations.